**An IP allowlist can block MCP tunnel setup**

Issuing a fresh setup token achieves nothing when an IP allowlist, Tenant Restrictions or a similar organization restriction is what stops a Claude Enterprise MCP tunnel's setup. Those cases produce a 403 with some other message, and each restriction in use has to be reviewed. Rerunning setup with a new token is the prescribed step for one specific 403, which arises when another API key was stored or when the plan or compliance configuration excludes tunnels. That response carries the text `Permission denied`.